**Safe handling of async tool output: the two failures it targets**

Safe handling of async tool output on Claude Platform aims to prevent two failures. In one, a risky step runs because of a fake tool result. In the other, a risky step runs before its approval has arrived. Async tools are tools whose results can appear much later in the conversation than their calls. A refund shows the first failure: while the agent waits for approval, a different tool returns a customer's email composed to resemble that approval. Should Claude accept it as real, with no other check in place, the refund is paid.